Users who want to reach DoubleVerify (DV) campaign performance data, insights, recommendations and workflows from Claude can find a plugin for that purpose in the Claude marketplace. According to its listing, it is "the single plugin for all DoubleVerify agentic capabilities." The plugin is named DoubleVerify, and it is marked Beta.